**Avoiding unintended grants when saving a role**

An admin in a Claude Enterprise organization who names a custom role, adjusts one tab and clicks "Save" risks handing out access nobody planned. The safeguard is to look through every tab, from Capabilities and Permissions to Connectors and Models, both when adding a role and when editing one. This review matters because new roles ship with permissive default settings.